Nobody at a crane rental company remembers whether certificates were handed to the installer when Claude was first wired to the fleet-tracking tools. There is one Kubernetes install, one Docker Compose install, and a contractor who is about to email former employees to ask.

The configuration of a Claude Enterprise MCP tunnel already holds the answer. In the Helm values:

* `caSecret` means a certificate authority (CA) and its key were supplied.
* `serverCertSecret` means a server certificate was supplied.
* Neither key means setup created the CA.

On the Docker Compose `setup` service:

* `--register-ca` means setup created the CA.
* `--ca-dir` means a CA and its key were supplied.
* No such flag corresponds to a supplied server certificate.

The result picks the CA replacement procedure. Installs done with `kubectl apply` or Kustomize always count as the server-certificate case and use the Helm steps.